**Refused before any block finished**

Sometimes a refusal lands so early that the turn has no completed block to pass along. In that situation the second model has nothing to take over, so it begins the turn from the start, and any server tools may execute once more. Leaving all complete blocks out of `messages` on purpose produces the same outcome, and those blocks are then thrown away. For `container`, the retry mirrors the turn's opening request. This is the start-again case of a token retry in Resumable Messages, a Claude API beta.